Background subagents and workflows hold a non-interactive Claude Code run (`claude -p`) open after Claude finishes its turn and stdin has closed. The run stays open until each one finishes or until the background-work cap ends the wait. That cap is 10 minutes after Claude's most recent turn by default, and reaching it stops the work and discards its partial results. `CLAUDE_CODE_PRINT_BG_WAIT_CEILING_MS` changes the cap, in milliseconds.